An engineer at a grocery delivery service plans to split her shopping assistant into separate helpers for search, cart and support, each called by a coordinator. She wants to know what the split would cost.

Anthropic's September 2, 2026 guide to commerce agents calls one subagent per domain tempting but suboptimal in practice. A commerce conversation is one tightly coupled session across multiple intents and turns, and it requires considerable shared context. In a subagent architecture the orchestrator, the coordinating agent, holds the cart or staged changes, the user's preferences and the conversation history.

Every handoff to a subagent is therefore state-lossy. The guide says this often hurts the quality of the subagent's response and, in turn, the overall response. Each handoff can also cost several times the tokens, and it adds seconds of latency.